**Testing whether recorded actuals can be trusted**

An estimator looking at recorded actuals for a part needs a way to judge whether the numbers are believable. The internal CAD model provides that cross-check, which is why having actuals on record is no reason to leave the model unbuilt. Actuals sit at rung 2, and those flagged `probable_standard` are explicitly considered not credible enough to justify skipping the build. The Claude for Manufacturing plugin sets this rule for step 7, the design step, in its rfq-to-quote skill.